**Q: I assume the examples in Anthropic's Cowork deployment guide all come from its engineers. Would there be anything in it for a legal or finance group?**

That assumption is mistaken. In "Deploying Claude across your organization: How Anthropic uses Cowork", the internal examples come from four of Anthropic's own teams: finance, legal, sales, and product. Both of the functions you mention are on that list. The examples also extend beyond Anthropic, since the guide places its own teams' cases alongside those of customers running Claude Cowork in production, including Thomson Reuters, Zapier, and Jamf. A reader gets Anthropic's internal experience with Claude Cowork together with that of outside organizations.